**Blank thinking text after a model change**

An interface that shows the model's thinking can go blank once its Claude API requests are pointed at Claude Opus 5.6. Empty thinking text is the default on that model and on all Claude 4.7 and later models. It is worth checking whenever a migration to adaptive thinking includes a model upgrade. To get the text, the request sets `display` to `"summarized"`.